Evaluation questions for an MCP server are supposed to be answerable with read-only, non-destructive operations. If checking a question shows that it calls for a WRITE or DESTRUCTIVE operation, that operation gets flagged, and the whole `<qa_pair>` (the XML element pairing the question with its answer) is taken out of the evaluation file. Both the flagging and the removal are steps of the verification process described in the MCP Server Evaluation Guide, a reference document in Anthropic's mcp-builder skill.